While planning a roadmap for a note-taking app that connects to Model Context Protocol (MCP) servers, Tomasz asks why his engineers hesitate to let servers request model completions through the app. They say nobody can agree on what surrounding context the app should pass along.

Their concern matches the reasoning in SEP-1577, an MCP proposal created on 2025-09-30. It stated that context inclusion in sampling was ambiguously defined, which made sampling particularly tricky to implement fully. Together with other precautions that sampling needs, this may have contributed to low adoption in clients of a feature introduced in the November 2024 MCP spec.

SEP-1577 soft-deprecated `includeContext` values other than `"none"` and made context support explicitly optional, so Tomasz's team can implement sampling without it. The other precautions were unaffected. Current requirements are in the MCP specification.